Adding layers of security and control to the agent stack was the aim of a collaboration between Anthropic and NVIDIA, as Anthropic described it on September 28, 2026. That was also the day NVIDIA announced an open software platform, together with a reference system design, for strengthening AI security. NVIDIA named it the Open Agent Safety Platform.